The settings screen of a reverse-engineering workbench has a dropdown in which `claude-mythos-5-1` carries the label "newest". A user at the verified organization that runs the tool reports that the label looks wrong.

The user is right. The current Mythos model is Claude Mythos 5.2. Claude Mythos 5.1 still has the status Active (verification required), so the entry can stay, but the "newest" tag no longer belongs to it.

Before changing the workbench's default, the developer does not need to discover differences by trial and error. Anthropic provides a migration guide that covers what changes in a move from Claude Mythos 5.1 to Claude Mythos 5.2. It is a section of the Claude Fable 5.2 migration guide: https://platform.claude.com/docs/en/models/fable-5-2/migration-guide#migrating-from-claude-mythos-5-1-to-claude-mythos-5-2